**I use Claude Code most days and want to try skills that come from an MCP server. Which version do I need, and where does it run?**

You need Claude Code v2.1.331 or later. The feature is named Skills over MCP, and it lets an MCP server deliver skills alongside its tools. It is in beta in Claude and in Claude Code, where it runs in the terminal and in the Desktop app's Code tab. When Anthropic announced it on November 24, 2026, it was also rolling out in the VS Code extension.